Leaving thinking unspecified did not make two models behave alike in Anthropic's 79-task agent test of October 7, 2026. Claude Haiku 4.5 thought on 22% of requests, and Claude Haiku 5.5, whose effort Anthropic had set to `medium`, thought on 59%. Neither received a thinking setting or an output limit, which left thinking to the service's own per-model configuration. That service was Claude Managed Agents, and the result compares each Haiku model as it is served there rather than under matched settings.